**Q: We deleted a Claude Code agent proxy profile, and the compliance feed shows `deleted_rule_count: 0`. So the profile had no rules, right?**

Not necessarily. A Claude Code agent proxy profile is a named, reusable bundle of access policy. When one is deleted, the Compliance API activity feed (`GET /v1/compliance/activities`) records a `ccr_agent_proxy_profile_deleted` activity with three counts of what was deleted with it: `deleted_credential_count`, `deleted_destination_count` and `deleted_rule_count`. All three are best-effort, and each has a companion flag: `deleted_credentials_unknown`, `deleted_destinations_unknown` and `deleted_rules_unknown`. When a flag is true, the matching count could not be determined, and a 0 does not mean the profile had none. In your case, check `deleted_rules_unknown` before you conclude that the profile had no rules.